**Which extended thinking mode should I pick for a new project on a recent Claude model?**

Use adaptive thinking. Extended thinking lets Claude reason before it writes its answer, and adaptive is the recommended mode for Claude 4.6 and later models. That group covers Claude Fable and Claude Mythos 5, 5.1 and 5.2, Claude Opus 4.6 and later, and Claude Sonnet 4.6 and later. With adaptive thinking, these models decide dynamically when to think and how much, so you don't set a token amount for reasoning yourself. In the Anthropic PHP SDK for the Claude API, you request the mode through an argument to `$client->messages->create(...)`:

```php
thinking: ['type' => 'adaptive'],
```